A release engineer finds a shared build machine that exports both a Foundry API key and a Microsoft Entra ID token. He can't tell which one his Claude commands use, and he wants to force a particular one.

The `ant` CLI, the official Claude Platform command-line tool, settles this with two rules for Claude in Microsoft Foundry. When the key (`ANTHROPIC_FOUNDRY_API_KEY`) and the token (`ANTHROPIC_FOUNDRY_AUTH_TOKEN`) both come from the environment, the token wins, as it does in Claude Code, and `ant` prints a note. When one of the two is piped in, the piped one is used.

Piping is done with `--foundry-api-key-stdin` for the key and `--foundry-auth-token-stdin` for the token. Each flag reads its value from standard input. To use the key on this machine despite the exported token, he pipes it to `--foundry-api-key-stdin`.